**Q: Claude Mythos 5.2 shows as "Active (verification required)". Active means anyone with a Claude API account can call it, right?**

Not quite, because the words in parentheses are a condition of use. Claude Mythos 5.2 is an active model, but only organizations that Anthropic has verified are allowed to use it.

The route in is an application. Anthropic runs verification programs, the Cyber Verification Program among them, and your organization requests access by applying to whichever program covers its use case. Start by working out which program matches what you intend to build, then apply to that one. Claude Mythos 5.2 is the same model as Claude Fable 5.2 and has identical specifications and pricing.